The chain `versions().list(agent.id()).autoPager()` on `client.beta().agents()` gives Java code something to loop over: all versions of one Claude Managed Agents agent. Versions accumulate because each update that changes the agent, a reusable definition of model, system prompt and tools, creates another. Inside a for-each loop, each entry offers `version()` and `updatedAt()`:

```java
for (var version : client.beta().agents().versions().list(agent.id()).autoPager()) {
    System.out.println("Version " + version.version() + ": " + version.updatedAt());
}
```

These methods are part of the beta namespace of Anthropic's Java SDK.